**`shadow` and `fill`**

`shadow` and `fill` are box properties in the message `style` that a Claude Code mod passes to `$.theme.set`. `shadow` is an object with `x`, `y`, `blur`, and `color`. `fill` draws a gradient or a vector drawing behind the text. This JavaScript uses both on your messages:

```javascript
const style = {
  UserMessage: {
    shadow: { x: 0, y: 2, blur: 8, color: 'rgba(0, 0, 0, 0.15)' },
    fill: { gradient: { stops: ['#dbe8ff', '#c4d6f5'] } },
  },
}
```

The result appears in the Desktop app's Code tab with Claude Code v2.1.329 or later.